Noor, a network engineer at a manufacturer, sees odd results on days when the routing script answers slowly. Some new Claude sessions use an earlier proxy, some fail, and a few use no proxy.

In Claude Desktop on 3P, version 20.24353.0 or later, a PAC (proxy auto-configuration) script pinned with `egressProxyPacUrl` has a time limit. If it takes more than 2 seconds to answer, new sessions use a proxy that the script named earlier for the inference endpoint. Requests fail if that proxy blocks the endpoint.

Direct connections have two causes. A session connects directly if it starts before the script has named a proxy. It can also connect directly when the script allows `DIRECT` and the proxy accepts no connection.

Noor should keep the script's answer within 2 seconds and confirm that each proxy it names for the inference endpoint allows that endpoint.